**Is the Claude prompt cache limited to 5 minutes?**

*I was told cached prompts always expire on a 5-minute timer. Our users often reply after 20 minutes. Are we out of luck?*

Five minutes is only the default lifetime. Anthropic also offers a 1-hour cache duration, at additional cost, and it is available on every platform that supports prompt caching. In a Messages API request, add a `ttl` (time to live) value to the `cache_control` definition:

```json
"cache_control": {
  "type": "ephemeral",
  "ttl": "1h"
}
```

The `type` remains `"ephemeral"`. A 20-minute gap fits the intended use: prompts sent less often than every 5 minutes but more often than every hour. Prompts used more frequently can stay on the 5-minute cache, which refreshes at no additional charge.